**Two migration options for JSON and YAML prefills**

JSON and YAML prefills were partial assistant messages that locked Claude into a structure. Claude 4.6 and later models and Claude Mythos Preview return a 400 error for a prefill on the last assistant turn, so these applications have two routes. The first to try is describing the structure in the prompt: newer models can reliably match complex schemas when told to, especially with retries. The other is structured outputs, the Claude Platform feature built specifically to make responses follow a given schema.